A lab manager knows which grants are due this quarter, but every year the team begins drafting too late. She usually counts back weeks on a wall calendar to guess when each application should start.

Since Claude already plotted her funders on a grant options chart in a Claude.ai chat, she can ask for the calendar work in the same conversation. Claude writes a week-by-week schedule using the deadlines from the chart, and it calculates each start date backward from the submission date. A prompt that limits the schedule to the near term reads:

```
Turn the next-90-days grants into a submission timeline. Work backwards from each deadline and tell me when to start each one.
```

The result is a schedule she can keep.